Some rules for Anthropic's hookify plugin should fire only when several tests succeed together, such as a check on the file path plus a check on the text being added. Each test is written as a `field`, an `operator` and a `pattern`, and the rule stays silent if any one of them fails to match. These tests go under `conditions` in the hookify rule's frontmatter, replacing the lone top-level `pattern`.

```yaml
conditions:
  - field: file_path
    operator: regex_match
    pattern: \.tsx?$
  - field: new_text
    operator: regex_match
    pattern: console\.log\(
```